**Reverting a regressed round**

A revert in the `/claude-api hillclimb` workflow undoes a round's change to a Claude-powered app before the eval loop continues. It is called for when a round fails to improve the test score and regresses on train too, train being the split of cases read while iterating. The timing matters: the change is undone before the next round begins, so that new changes are not stacked on top of one that lowered the score.